**No limit on upload size in my Claude tool yet. Is there a way to check cost before the request goes out?**

*First project on the Claude API. Someone could submit a whole book and I'd only find out from the bill.*

Use token counting as an ingestion gate. Tokens are the units that the Claude API bills, so counting them at the point where user content enters your application tells you how large an input is before you send it to the model. The gate is the check you place at that entry point, and your application decides what passes through. This lever applies whenever an application accepts unbounded user-supplied input, meaning text or content whose size you don't control.